**Q: I'm setting up the Sentry triage quickstart from Anthropic's claude-quickstarts repo, and it seems to need two different Sentry sign-ins. Did I break something?**

No, the quickstart in `managed-agents/sentry` uses two separate Sentry authorizations on purpose. The first belongs to the Sentry plugin for Claude Code. It is Claude Code's own MCP OAuth sign-in, reached with `/mcp`, and the guided setup uses it to list your orgs and projects and confirm the target with you. Claude Code owns that credential and does not expose it.

The second is for the scheduled Claude Managed Agent that writes the triage report. It is an `mcp_oauth` credential stored in a vault, which is the platform's credential store, and Anthropic refreshes it.